**Q: Experienced with REST, new to this endpoint. When downloading artifact content via the Compliance API, how do I say which thing I want? Artifact ID plus a version number?**

A: One identifier covers it. The Download artifact content endpoint of the Claude API's Compliance API has a single path parameter, `artifact_version_id`, which is a string. It points at one specific version of an artifact, so the path does not hold a separate artifact ID and version number. The route is:

```
GET /v1/compliance/apps/artifacts/{artifact_version_id}/content
```

Although the segment before the parameter reads `artifacts`, the value that goes in that slot is the artifact version ID, such as `claude_artifact_version_abc123`. The endpoint then returns the full text of that version.